**Q: I assumed the LlamaParse plugin for Claude only had parsing and search tools, with nothing for uploading or organizing files. True?**

That assumption is mistaken. The LlamaParse plugin's tool list in the Claude marketplace also includes seven tools for uploads, directories, and projects.

Two have names about uploading: `getUploadUrl` and `uploadFileByUrl`. Four have names about directories: `createDirectory`, `addFilesToDirectory`, `listDirectories`, and `listDirectory`. The last two differ only in being plural or singular, and they are separate tools. One more, `getUserProjects`, refers to projects. These seven ship in the same plugin as the document-processing and index tools, and the plugin requires a LlamaParse account.